`--callback-port` is a flag of `claude mcp add` in Claude Code that fixes the port used for the OAuth callback of a Model Context Protocol (MCP) server. Without it, Claude Code picks a random available port. Some servers require a specific redirect URI registered in advance, and the flag makes the port match a pre-registered URI of the form `http://localhost:PORT/callback`. It applies only to HTTP and SSE transports.

```bash
claude mcp add --transport http \
  --callback-port 8080 \
  my-server https://mcp.example.com/mcp
```